**Manual setup of the Sentry triage quickstart**

The Sentry triage quickstart for Claude Managed Agents (`managed-agents/sentry` in anthropics/claude-quickstarts) can be set up by hand, without Claude Code:

```bash
ant auth login
uv sync
./agents/setup.sh --org <org-slug> --project <project-slug>
uv run python deploy.py
uv run python run_now.py
```

Putting `ANTHROPIC_API_KEY` in `.env` can replace the login step, and leaving out the `setup.sh` flags makes the script prompt for them. `deploy.py` schedules the agent. `run_now.py` performs a manual run that streams the session and downloads `TRIAGE_REPORT.md` to `reports/<session_id>/`.